**We pin SDK versions carefully. Can I hardcode that advice blocks in Claude Managed Agents are always `text`?**

Pinning won't protect that assumption. In Managed Agents (beta), the advisor model's policy decides whether its advice reaches your client as readable text or as a `[{"type": "redacted"}]` placeholder, and that policy can change with no change to the API. Code that reads the `agent.thread_message_received` event carrying advice should therefore handle both `text` and `redacted` blocks, even if your advisor, such as Claude Opus 4.8, returns plaintext today.

There is also a trap on the sending side. If your app copies content from received events into events it sends, leave `redacted` blocks out. Clients can't send them, and an event containing one is rejected with a 400 validation error.